**When Claude Code doesn't offer Google, Workforce Identity, or Entra ID sign-in**

A developer whose organization uses the Enterprise Admin Console may see no in-app Google, Workforce Identity, or Entra ID sign-in in Claude Code. One cause is a cloud credential variable in that computer's managed settings. With certain such variables present, Claude Code signs model requests using credentials already on the computer, for example the file that `GOOGLE_APPLICATION_CREDENTIALS` points to. To identify the variable, run `/status` and read the **Managed settings (remote)** row, which names it beside the message `your organization's sign-in to its cloud provider is not used`.